The `ant` CLI worker works with memory stores in self-hosted Claude Managed Agents (beta), using the default sync settings. The SDK workers for Python, TypeScript and Go support memory stores too, and they differ in one respect: their sync is configurable. Memory store support therefore exists on both kinds of worker, and only control over sync sets them apart.